**Briefing: Zoom Phone alert setting scopes and the `patch` exception**

**Where the mapping lives.** The Zoom plugin is stored under `partner-built/zoom-plugin` in Anthropic's knowledge-work-plugins GitHub repository. Inside its OAuth skill, the file `skills/oauth/references/granular-scopes.md` tabulates Zoom API endpoints against their granular OAuth scopes, the permission strings assigned per endpoint. The file attributes its content to Zoom's developer documentation page on granular OAuth scopes.

**What it lists for alerts.** The Zoom Phone Alerts table has five endpoints, and each one appears with an `:admin` scope and a `:master` scope.

| Endpoint | Scope before the suffix |
|---|---|
| Add an alert setting | `phone:write:alert_setting` |
| Get alert setting details | `phone:read:alert_setting` |
| List alert settings with paging query | `phone:read:list_alert_settings` |
| Update an alert setting | `phone:patch:alert_setting` |
| Delete an alert setting | `phone:delete:alert_setting` |

**The exception.** Although the endpoint is called Update an alert setting, its scope does not contain the word `update`. The action word is `patch`. This departs from webinar endpoints in the same file, where Update a webinar survey is paired with `webinar:update:survey` and Update live stream status with `webinar:update:livestream_status`. The two strings listed for modifying an alert setting are:

```
phone:patch:alert_setting:admin
phone:patch:alert_setting:master
```

**Single versus list reads.** Two separate read scopes exist for alerts. Fetching the details of one setting uses the singular `alert_setting` resource, and paging through settings uses `list_alert_settings`. An app that calls both endpoints has two entries to look up in the file.